Your Anthropic account team needs to hear about a bucket that stops working as soon as you notice the problem. For Enterprise Frontier Safeguards (EFS, beta) on Claude Platform on AWS, Anthropic can't write data to your bucket while the failure lasts. The affected data isn't held indefinitely: about 1 day after it was sent, Anthropic deletes whatever it hasn't recovered.